"If I change this billing function, what else breaks?" A junior engineer at a utility company asks this before touching a routine that is called from several places and passes through more than one framework. Last time, a small edit caused a failure in a part of the system she had never opened.

Anthropic's Code Modernization Playbook addresses this worry under the heading of deep codebase awareness, meaning a tool's grasp of project structures, dependencies and architectural patterns. It says advanced tools like Claude Code can trace execution paths through multiple files and frameworks. According to the playbook, such tools understand how changes propagate through systems and identify potential impacts before they become problems. For her edit, the relevant ability is following the function's execution path and finding what the change would affect before it ships.